A request sent from within the corporate network and a request sent from an external IP address are examined with equal scrutiny under Zero Trust security. Where a request originates makes no difference, because each one has to pass authentication and authorization. Anthropic's guide on Zero Trust for AI agents lists this rule among the framework's three defining principles under the name "never trust and always verify."